The Promptfoo evaluation suite for the Text-to-SQL with Claude cookbook, part of Anthropic's claude-cookbooks repository, comes with a warning about rate limits. Its README says that running the full suite "may require higher than normal rate limits." The README's suggestion is to consider running only a subset of the tests in promptfoo instead of all of them.